An accounts clerk wants to hand off a chore: checking three supplier invoices against purchase orders in his browser. His worry is that he will have to sit and click "yes" before every step, which would save him little time.

Claude in Chrome, which puts Claude in a browser side panel, changed on this point with its general availability release. From that release, Claude can take actions in the browser on its own, where previously each one needed approval. The actions still pass a check: Anthropic says that a safety classifier, an automated component that judges a proposed action, validates every action before it is performed.

The clerk can therefore assign the chore without approving each step himself. Anthropic's announcement illustrates a job of this kind, showing Claude in the side panel having matched three invoices to purchase orders and flagged one for review.